**Q: I've got the Slack × Claude Managed Agents quickstart running, and now I'd like to add a vault or maybe a second agent. What does that involve?**

Each new resource is one more file: `memory_stores/<name>.yaml` for a memory store, `vaults/<name>.yaml` for a vault, or another `agents/<name>.md` for an additional agent. Then apply with the `ant` CLI, naming whichever of these directories exist in your project:

```bash
ant apply --yes agents environments memory_stores vaults
```

The command creates the resource and records it in `claude-lock.json`. To use it from code, read its ID in `src/resources.ts` the same way the agent's ID is read there.